Seeing what a Cowork project costs became possible for administrators of third-party (3P) Claude Desktop deployments on 2026-12-08. People filled in tags on their projects, for instance a client tag, and those tags were sent along with the project's usage to the organization's telemetry collector. Claude Desktop v18.57950.1 added this as a beta configuration key named `usageTags`.